**Q: We create a lot of Zoom meetings, and I keep wondering what the service should do if it can't get a fresh access token. What does the Zoom plugin's architecture guide suggest?**

It gives a two-step answer in its fallback matrix, a table pairing each failure with a primary response and a fallback. For a token refresh failure, the Zoom plugin's reference "Distributed Meeting Creation and Event Processing with Fallbacks" (anthropics/knowledge-work-plugins) sets the primary response as retrying the token exchange. The fallback reads "Fail fast + alert + pause new create requests": fail immediately, raise an alert, and hold off on new meeting-create requests. In this design, tokens come from a central token broker protected by a distributed lock (Redis or a Postgres advisory lock).